**Is there sample code for the MCP install consent dialog proposal?**

*I'm building an MCP client and want to copy the official implementation of SEP-1024. Where's the repo?*

SEP-1024, "MCP Client Security Requirements for Local Server Installation," doesn't point to one. Its reference implementation is marked N/A. This Model Context Protocol (MCP) proposal, a Standards Track document by Den Delimarsky created 2025-07-22, states requirements for clients with one-click local server setup: show the exact untruncated command, all arguments, and a danger warning, then wait for explicit approval. As prior examples it mentions that Visual Studio Code and Cursor have consent dialogs. SEP-1024 has Final status and is kept as a historical record, so the current MCP specification is the authority on what your client must do.